**A Plugin's `updated_at` timestamp**

`updated_at` is an RFC 3339 timestamp on the Plugins API's Plugin object. It moves when the served version changes, which includes pinning an unpinned Plugin to the version it already serves, and it normally moves on a new version. A version saved in claude.ai that waits for its content scan moves it on becoming the served version, not necessarily on being stored. Changes to installation settings or shares leave it alone. The API is Claude Enterprise only, excluding Claude Console and HIPAA-readiness organizations.